Deleted and nonexistent projects are the normal reasons for a project 404 `not_found_error` in the Claude Compliance API, but a live project can trigger one too, as some projects in the new projects experience are not returned. Which wording you see depends on the call. Requests for a project's detail, attachments, or collaborators say `No project is found with the provided id.` A request to `DELETE /v1/compliance/apps/projects/{project_id}` says `No project found with provided id, or it has already been deleted.`